Meeting the requirements of several privacy regimes is the need behind one Claude marketplace plugin. The regimes it names are the General Data Protection Regulation (GDPR), the EU ePrivacy Directive, the California Consumer Privacy Act (CCPA), other US state privacy laws, and privacy rules across markets. Founders, agencies, and developers who face those requirements are the intended audience of that plugin, "iubenda: Privacy policy & cookie banner".